During live matches, a sports desk asks a Claude agent to gather background on whichever player just scored. The notes are thorough, but they often land after the commentators have moved on. The developer would accept slightly less polish for quicker delivery.

An elapsed-time clock suits this goal. The developer tells the model that time matters and shows it how much time has elapsed during the run. In Anthropic's tests, agent runs took 7% to 47% less time this way.

The speed has a price, which is why the clock counts as a tradeoff lever on the Claude Platform and not a free win: the same tests lost a few points of score. Because the results are internal and directional, the desk should compare run time and note quality with and without the clock on its own requests.